**Q: I was browsing anthropics/oncall-kit on GitHub and found an incident thread called INC-2031 with named engineers in it. That's a real Anthropic outage write-up, right?**

No, it's made up. The file is `test-fixtures/corpus/threads/INC-2031.md` in the On-Call Kit, a reference implementation for putting Claude in a team's incident channel. That directory holds fictional incident threads used as test fixtures, and this one says so in its heading:

```
# INC-2031 — 2026-06-28 (FICTIONAL — test fixture)
```

The engineers in it, Jordan Lee and Priya Shah, are invented, and so are the events, including the 2026-06-28 date and the CI failure they work through. Treat it as sample incident data, not as a record of something that happened.